**Q: Can someone paste a working Claude Code config that hides my npm token completely from sandboxed commands but still lets GitHub API calls authenticate?**

This one does both:

```json
{
  "sandbox": {
    "credentials": {
      "envVars": [
        { "name": "NPM_TOKEN", "mode": "deny" },
        { "name": "GITHUB_TOKEN", "mode": "mask", "injectHosts": ["api.github.com"] }
      ]
    },
    "network": {
      "tlsTerminate": {},
      "allowedDomains": ["api.github.com"]
    }
  }
}
```

`NPM_TOKEN` is removed from the environment that sandboxed commands start with. `GITHUB_TOKEN` is replaced by a per-session sentinel value, and the sandbox proxy substitutes the real token on requests to `api.github.com`. The `network` block matters: `tlsTerminate` is needed for the substitution, and any host in `injectHosts` must also be in `allowedDomains`. Put this in `~/.claude/settings.json` or managed settings, since Claude Code drops `mask` entries from project and local settings files.